**A chat follow-up that goes nowhere in Claude Managed Agents**

In a conversational agent built on Claude Managed Agents, a user types a second question and it does not go through. One cause to check is an earlier tool call that is still waiting for approval. Without async tools, such a paused call stands in the way of new messages to the session. Look back through the event stream for a tool-use event with `evaluated_permission` equal to `ask` that was never answered, and send the missing `user.tool_confirmation`.